**Finding a member's user ID from an email address**

Admin scripts often know a colleague's email but need the `user_...` ID. Scanning the organization's members in Python solves this, since each member object exposes `email`, `id` and `role`. The scan is complete even in a large organization: the page size of 10 below is not a total, and more pages are fetched as the loop advances. The Claude Admin API method behind it is `client.beta.organization.users.list`.

```python
ids_by_email = {
    user.email: user.id
    for user in client.beta.organization.users.list(limit=10)
}
```